**Nuanced language understanding in content moderation with Claude**

Nuanced understanding of language is required for effective content moderation, including systems built with Claude. In "This movie was great, I really enjoyed it. The main actor really killed it!", the system needs to recognize "killed it" as a metaphor and allow the comment. Conversely, "Delete this post now or you better hide. I am coming after you and your family." should be flagged, although violence is never explicitly mentioned.